**Q: How big was the ruleset in the Claude Cookbook moderation example, and did it take many retries? Also, can I reuse it for our ad reviews?**

In the sample run of "Content policy enforcement with Claude," published August 13, 2026, no retry was needed. Claude compiled the Northwind Media Network ad creative acceptance policy in round 0, the first attempt, and the static validator reported no problems:

```
round 0: clean

22 rules · 6 derived fields · 2 uncompilable
```

Derived fields are yes/no judgments answered by the model at extraction time, and uncompilable clauses are those surfaced instead of turned into rules. Reuse the pattern with your own policy, but not these rules. The company and policy are made up, don't represent real advertising or moderation requirements, and aren't compliance guidance.